Someone reviewing a page's HTML may come across `fill="#D97757"` on a lone `<path>`, wrapped in `<svg xmlns="http://www.w3.org/2000/svg" viewBox="0 0 24 24" width="20" height="20" aria-hidden="true">` and followed by words such as "Sign in with Claude". That one path is the Claude logo as it appears in Anthropic's Claude button samples. The sign-in button and the Linked billing button carry the same SVG, and both come from Claude Platform OAuth, a Beta Service that might not be suitable for production use.